**anthropics/claude-code-base-action is a mirror**

The GitHub repository anthropics/claude-code-base-action is an automated mirror. Its contents come from the `base-action` directory of another repository, anthropics/claude-code-action. The README of the mirror opens with the warning "Do not submit PRs or issues to this repository." Contributions belong in the main anthropics/claude-code-action repository, which is where issues are reported, pull requests are submitted and the documentation can be viewed.